**No package needed for a remote-only MCP server**

Kwame, a solo developer, hosts a recipe-search Model Context Protocol (MCP) server on the web. Nobody installs it locally. He has started assembling a throwaway npm package, only because he assumes that every listing needs one and that he must prove he owns it.

He can drop that work. In the MCP Registry, currently in preview, a server whose `server.json` contains only `remotes`, the array of network endpoints, does not need a `packages` entry. With no package declared, package ownership verification does not apply to it.

```json
"remotes": [
  {
    "type": "streamable-http",
    "url": "https://recipes.example.com/mcp"
  }
]
```

Other rules still hold for Kwame. The Registry verifies that he controls the namespace in the server `name`, and his server must be publicly accessible at its URL.